Anthropic Sandbox Runtime (srt) supports bubblewrap 0.4.0 and later, with one exception that needs 0.5.0 or newer. A `denyRead` entry or credential mask that names something other than a regular file, such as a fifo, a socket or a device node, cannot be applied on an older bubblewrap. Those versions create a file at the destination instead of binding over what is there, which fails on a read-only mount and blocks on a fifo.